**How to check whether a Claude feature is in beta and whether your plan has it**

These steps help when you have heard of a Claude feature and want to know whether it is still pre-release and whether you can use it.

1. Open the Claude Help Center article titled "Available beta and research preview features". It holds a table of the features currently in beta or research preview across Anthropic's products.
2. Find the feature in the table. Each row gives the feature's name, its category and its status. The categories are API and developer, Claude Code, Artifacts, Enterprise admin, Connectors, Projects and Meetings.
3. Read the status column. Every entry in the table carries the status Beta, the label for features that are stable enough for regular use but are still being refined.
4. Click the feature's name to open its own article, and confirm there which plans support it. Availability varies by plan, so a row in the table does not show that your plan includes the feature.
5. After trying the feature, send your feedback to Anthropic's Support team. Feedback on beta and research preview features helps inform Anthropic's decisions about them.